An online bookstore's cover-review tool uploads images, removes rejected ones, and draws a settings screen showing stored files, skills and available models. Its developer wants to grant exactly those abilities. On Claude Platform on AWS each route maps to an IAM action with the prefix `aws-external-anthropic`:

| Task | Route | Action |
| --- | --- | --- |
| Upload a file | `POST /v1/files` | `CreateFile` |
| Remove a file | `DELETE /v1/files/{id}` | `DeleteFile` |
| Show files | `GET /v1/files` | `ListFiles` |
| Show skills | `GET /v1/skills` | `ListSkills` |
| Show models | `GET /v1/models` | `ListModels` |
| Look up one model | `GET /v1/models/{id}` | `GetModel` |

Collection routes use the `List` actions, while fetching one model by ID needs `GetModel`. A role with only `ListModels` is not authorized for the single-model lookup.